To learn who should be asked about an unrecognized chat or session tag value, change the grouping of the report from the tag to `actor` and filter on the text displayed in the row. This applies to the beta tag reports of the Usage and Cost Analytics API on Claude Platform (header `analytics-usage-cost-2026-08-24`). The situation arises when the value sent by a member's Claude app corresponds to none of the values the tag has. The report signals it with a `tags.claude_apps` value whose text starts with `anthropic:unknown`.